At a five-person tooling shop, every developer writes Claude Code mods, the plugins that run code inside Claude Code. The founder is tired of their prompt hooks being skipped and wants them all to run.

The built-in guard, `sec-default@builtin`, passes over those hooks by default. Leaving it out of `prependPlugins` in managed settings removes it, and an empty list is enough:

```json
{
  "prependPlugins": []
}
```

The cost is larger than the skipped events. The whole guard goes. A user's mod can then do what the guard otherwise stops, which includes rewriting the system prompt and the managed `CLAUDE.md`. The guard's options, such as `allowManagedModsOnly`, no longer apply. If only one mod needs these events, installing it so that it counts as the organization's own lets its hooks run and keeps the guard for the rest.